Mei, a market researcher, has months of interview analysis in Claude projects. After learning that her employer's Claude Enterprise seats are switching from Standard and Premium to a single usage-based seat, she begins pasting old chats into documents in case they vanish.

The copying isn't necessary. Anthropic's seat migration for Claude Enterprise preserves all of her data, including conversations, projects, memories and uploaded files. Colleagues who work in Claude Code will see no change to their active sessions. Mei will notice three things at most. Claude will be unavailable while Anthropic performs the migration. She must log out and log back in afterward. And the seat type label in her profile may read "Claude Enterprise" instead of "Standard" or "Premium". Nothing else in her Claude.ai experience visibly changes.